**Can Voyage AI models be obtained through AWS?**

Yes. A developer who pairs Claude with an embeddings provider and wants to obtain the models through AWS has an option for Voyage AI. Embeddings, the numerical representations of text used in tasks such as search and recommendations, come from outside vendors because Anthropic does not offer such a model. The MongoDB documentation explains how to deploy the Voyage AI models this way. The place to look is AWS Marketplace, under the seller profile of MongoDB.